The Files API and memory stores are two Claude Managed Agents primitives in the launch-your-agent skill's map. At `/v1/files`, the Files API supports upload, listing with `?scope_id=` and download, and the skill relies on it for eval cases, inputs the founder has on hand and retrieval of the agent's outputs. Memory stores answer the interview's question about learning: a store is created with `POST /v1/memory_stores` and attached through the session's `resources[]`.